`/v1/sessions` is the collection path of the beta Sessions API on the Claude platform, and it serves two operations that differ only in HTTP method. Sent with `POST`, a request to this path runs Create Session. Sent with `GET`, it runs List Sessions. Neither call carries a session ID in its path.

```
POST /v1/sessions    Create Session
GET  /v1/sessions    List Sessions
```